**I was browsing anthropics/oncall-kit on GitHub and found `test-fixtures/corpus/releases-feed.md`, full of production deploys. Those are made up, right, and not a real team's release log?**

Yes, they are made up. The file's heading labels it "FICTIONAL — test fixture, excerpt". It is sample data in the On-Call Kit, Anthropic's reference implementation for putting Claude in a team's incident channel, and it imitates part of a #releases channel feed. The timestamped entries cover deploys, a release, a config change, a node image bump and a forward-fix, for example:

```
[2026-05-16 21:55] deploy: merge-coordinator v2.31 → prod
[2026-06-17 23:30] node image bump: gpu-pool → v2026.06c
[2026-06-28 12:44] forward-fix for PR #8804 merged (build green)
```

None of these lines records a real event.